**Q: Our `pause_turn` handler for Claude web search has always just resent the assistant message. After we enabled Resumable Messages, some continuations return 400. What changed?**

The way to continue changed. Resumable Messages is a beta feature of the Claude API, and when a request enables it, a response with `stop_reason: "pause_turn"` (a long-running search turn that the API paused) has to be continued using the resumption token from that response. A follow-up request that enables Resumable Messages but carries no token can be rejected with a 400 error.

Update the handler to keep the token and use it when continuing. Also revisit your search cap: when resuming by token, `max_uses` applies per request, so the whole turn can exceed that number.